Seven slash commands ship with the Investment Banking Plugin in Anthropic's anthropics/financial-services repository:

```
/one-pager [company]
/cim [company]
/teaser [company]
/buyer-list [company]
/merger-model [deal]
/process-letter [deal]
/deal-tracker
```

Four of them take a company as their argument, two take a deal, and `/deal-tracker` takes nothing. The name `/cim` refers to a Confidential Information Memorandum.